**Q: Everything else in Claude Code seems to go in `settings.json`, so I added an `mcpServers` block there. The servers never show up. Did I format it wrong?**

Formatting won't fix it. Claude Code's `settings.json` does not read an `mcpServers` key, so MCP servers added there never appear. Where they go depends on the scope you want.

For project servers, define them in `.mcp.json` at the repository root, under the `mcpServers` key. For user-scoped servers, add them from the command line with:

```bash
claude mcp add --scope user
```

Afterward, the `/mcp` command shows which MCP servers are connected and what their status is.